**Q: Need to keep Code sessions for certain Claude Desktop 3P users. What do I change on the Claude Code side, and where?**

In addition to changing the retention keys of Claude Desktop on third-party (3P), set `cleanupPeriodDays` to `36500` in these places:

- The Claude Code managed settings on their devices
- Each SSH host or WSL distribution where they run Code sessions
- Server-managed settings or a Claude apps gateway's `code` settings, if their Code sessions get them

Deploy this together with two related changes. Where no Claude Code managed settings exist yet, set `parentSettingsBehavior` to `"merge"` in the settings that you create. If developers on those devices sign in to the Enterprise Admin Console from Claude Code, set `forceLoginOrgUUID` to your organization's ID. Claude Code then keeps those sessions' conversations, checkpoints, and large tool outputs.